# Worked Example: Claude Code Action in a Nix Environment

A team manages its packages with Nix and wants Claude Code Action (`anthropics/claude-code-action`) to review pull requests automatically, with the full commit history available.

**Executables.** The action accepts custom paths for Claude Code and for Bun. Nix/NixOS is one common use case. Others are Docker containers with pre-installed executables, custom build environments with specific version requirements, and debugging issues with particular versions.

```yaml
- uses: anthropics/claude-code-action@v1
  with:
    anthropic_api_key: ${{ secrets.ANTHROPIC_API_KEY }}
    path_to_claude_code_executable: "/path/to/custom/claude"
    path_to_bun_executable: "/path/to/custom/bun"
    prompt: "Review this PR for security vulnerabilities"
```

Because custom paths are provided, automatic installation is skipped, and the team must make both executables available in the GitHub Actions environment. An older Claude Code may cause problems if the action uses newer features, and an incompatible Bun may cause runtime errors.

**Mode.** The `prompt` input puts the action in automation mode, so it executes immediately with no @claude mention. Leaving `prompt` out would give interactive mode, which waits for mentions in comments. No mode setting is needed.

**History.** For performance the action uses shallow clones, which hold only part of the history: `--depth=20` for PRs and `--depth=1` for new branches. Full history is configured in the checkout step before Claude is called. The action's FAQ gives this example:

```
- uses: actions/checkout@v6
  depth: 0 # will fetch full repo history
```

**Tools.** The action automatically configures two MCP servers that supply tools, a GitHub MCP server for GitHub API operations and a file operations server for advanced file manipulation. The team still has to allow their tools explicitly via `claude_args` with `--allowedTools`.